**How do I grab only the newest event from Claude's compliance activity feed with cURL?**

Call the Compliance API's Activity Feed endpoint with `limit=1`:

```bash
curl --fail-with-body -sS \
  "https://api.anthropic.com/v1/compliance/activities?limit=1" \
  -H "x-api-key: $ANTHROPIC_COMPLIANCE_ACCESS_KEY" \
  -H "anthropic-version: 2026-10-21"
```

That request returns the most recent activity event in your organization. Any key that carries the `read:compliance_activities` scope can make it. Here the key is read from the `ANTHROPIC_COMPLIANCE_ACCESS_KEY` environment variable and passed in the `x-api-key` header, while `anthropic-version` is set to `2026-10-21`. The event arrives inside the `data` array of the JSON response, alongside `has_more`, `first_id`, and `last_id`.